**`inference_geo` and `service_tier` when usage has neither**

`inference_geo` and `service_tier` are both `null` in Claude's beta Usage and Cost Analytics API when the usage has no inference geo or no service tier. The legacy Usage and Cost API filled those gaps with placeholder strings, `"not_available"` for the geo and `"standard"` for the tier. The old geo string survives on the request side only: sending `inference_geos[]=not_available` continues to select the rows that have no inference geo.